When an ad names a specific price and the click leads to a page showing no price at all, the ad and its destination disagree. Anthropic's Small Business plugin describes that mismatch as the fastest way to waste a budget. The point sits among the rules for keeping ads out of trouble in the ad-manager skill's ad copy reference, under the instruction to match the ad to the landing page.